The `actions/github-script@v7` step in the PR code review example of the Claude Code Base Action README (`anthropics/claude-code-base-action`) follows the Claude Code step, whose id is `code-review`. It runs only if `steps.code-review.outputs.conclusion == 'success'`. Its script parses the JSON execution log at `steps.code-review.outputs.execution_file`, extracts the review, and posts it as a PR comment with `github.rest.issues.createComment`, authenticating with `secrets.GITHUB_TOKEN`. The step begins:

```yaml
- name: Extract and Comment PR Review
  if: steps.code-review.outputs.conclusion == 'success'
  uses: actions/github-script@v7
  with:
    github-token: ${{ secrets.GITHUB_TOKEN }}
    script: |
      const fs = require('fs');
      const executionFile = '${{ steps.code-review.outputs.execution_file }}';
      const executionLog = JSON.parse(fs.readFileSync(executionFile, 'utf8'));
```